Swift LSP, the Claude Code plugin that integrates Apple's SourceKit-LSP language server, works with projects that use Swift Package Manager. Its support is not confined to a single language: according to its listing in the Claude plugin marketplace, the plugin provides cross-language support that covers Swift and C-based languages.